Six new technicians start at a surveying company next month, and the trainer responsible for them knows they will not yet have the vocabulary to look things up in Autodesk's manuals. He would like them to ask in ordinary sentences and get up to speed sooner, and he is thinking of building a small help agent for them later.

The Autodesk Product Help listing on the Claude marketplace makes three claims that match his plans. It says the Autodesk Product Help MCP Server supports natural language queries, meaning questions phrased in everyday wording. It says the server accelerates onboarding. It also says the server provides a reliable foundation for intelligent agents built on authoritative Autodesk product documentation. The listing ties these benefits to the server's role as a read-only interface for searching, navigating and retrieving Autodesk help content.